**Q: I think tau2-bench is finally installed, but I'd like a cheap way to prove it works before the workshop starts. What should I run?**

Run the one-task smoke test from the τ-bench setup guide of Anthropic's "Picking the Right Model" workshop:

```bash
tau2 run \
  --domain airline \
  --agent-llm anthropic/claude-haiku-4-5 \
  --user-llm anthropic/claude-haiku-4-5 \
  --num-tasks 1 \
  --num-trials 1
```

It runs a single airline task once, with `anthropic/claude-haiku-4-5` as both the agent and the simulated user. Expect it to take 1-2 minutes. The terminal may sit quietly during that time while the agent and the simulated user exchange turns, so don't assume it has hung. The wiring works if the process exits cleanly and prints the `Agent Performance Metrics` panel.